The `COMPOSE_FILE` line in `.env` loads the Compose file for `cma-egress`, the egress gateway proxy of self-hosted Claude Managed Agents:

```
COMPOSE_FILE=docker-compose.yml:docker-compose.egress.yml
```

Any other Compose file that you use must be added to this line. A shell variable named `COMPOSE_FILE` overrides the `.env` value, so unset it. Because `docker-compose.egress.yml` sets the server's `egress` settings other than the allowed host list, don't add an `egress` section to `compose.config.yaml`.